During a code review, Hana sees that a colleague has set `defer_loading` to false on the four tools that their Claude agent uses constantly. The colleague wanted to be sure that those tools stay visible now that tool search is on.

The extra setting is unnecessary. Tool search keeps a tool's definition out of what Claude reads only when that definition contains `"defer_loading": True`, and Claude then looks the tool up through Anthropic's `tool_search_tool_bm25_20251119` tool. Claude reads every tool that lacks `defer_loading` in every request, so leaving the field out already keeps a tool loaded.

Hana suggests deleting the four false values and keeping `"defer_loading": True` only on the tools that Claude should look up. The four frequently used tools stay loaded, which matches the suggestion to keep the 3 to 5 most-used tools that way.